# How to Turn a Working Session with an Agent into an Agent Skill

This procedure produces an Agent Skill (reusable agent instructions kept in a `SKILL.md` file) from a task you actually perform.

**1. Do a real task with the agent.** Work through it in conversation, and give context, corrections and preferences whenever they are needed.

**2. Look back over the session for four kinds of material.**

- *Steps that worked:* the sequence of actions that led to success.
- *Your corrections:* the places where you steered the approach, for example "use library X instead of Y" or "check for edge case Z."
- *Input and output formats:* what the data looked like on the way in and on the way out.
- *Context you supplied:* facts, conventions or constraints of the project that the agent did not already know.

**3. Extract the reusable pattern.** Write it up as the first draft of the skill.

**4. Run the draft on real tasks.** A first draft usually needs refinement, and real execution shows where.

**5. Feed every result back.** Return all the results to the creation process, the successes as well as the failures, and ask three questions. What triggered false positives? What was missed? What could be cut?

**6. Revise, and repeat as needed.** One round of executing and then revising is already enough to improve quality noticeably. If the domain is complex, the skill will often benefit from several rounds.